Hana has just installed Ubuntu on a new laptop and wants to compile Anthropic's Rust client from a checkout so that she can work on it over the weekend. What must be on the machine first?

Developing the Anthropic SDK for Rust (anthropics/anthropic-sdk-rust) takes two things on any platform: Rust 1.94.1 or later, and a C compiler. The contributing guide's link for Rust points to https://rustup.rs. An older Rust version falls short of the stated prerequisite, so Hana should check which one she has.

Because she is on Linux, two more items apply: pkg-config and the OpenSSL headers. On Debian and Ubuntu, these come in the packages named `pkg-config` and `libssl-dev`. With Rust 1.94.1 or newer, a C compiler and those two packages installed, her laptop meets the listed prerequisites for development. Running the tests also needs Node.js.